Priya has just joined a team that builds a Windows desktop app with Zoom meetings embedded in it. Her lead asks her to learn how the app can draw its own meeting window, and she wants to know what to read and in which order.

The Zoom plugin, a partner-built Claude plugin for planning, building and debugging Zoom integrations, covers this topic. It lives in the GitHub repository anthropics/knowledge-work-plugins, under `partner-built/zoom-plugin`. Among its Zoom Meeting SDK (Windows) materials is a page in the Concepts category titled "Custom UI Architecture — How It Actually Works", stored at `skills/meeting-sdk/windows/concepts/custom-ui-architecture.md`.

That page lists one prerequisite, the SDK Architecture Pattern page (`sdk-architecture-pattern.md`). Priya should therefore read SDK Architecture Pattern first and then move on to the Custom UI architecture page.